**Q: What are the usual shapes for commands that rely on a plugin's own files?**

The plugin-dev command-development skill for Claude Code describes three, all built on `${CLAUDE_PLUGIN_ROOT}`, the plugin's absolute path.

The configuration-based pattern loads a config chosen by the first argument, then deploys using it:

```markdown
Load configuration: @${CLAUDE_PLUGIN_ROOT}/config/$1-deploy.json
```

The template-based pattern loads a template and has Claude generate documentation following its structure:

```markdown
Template: @${CLAUDE_PLUGIN_ROOT}/templates/docs.md
```

The multi-script pattern runs three scripts inline, then asks Claude to review outputs and report workflow status:

```markdown
Build: !`bash ${CLAUDE_PLUGIN_ROOT}/scripts/build.sh`
Test: !`bash ${CLAUDE_PLUGIN_ROOT}/scripts/test.sh`
Package: !`bash ${CLAUDE_PLUGIN_ROOT}/scripts/package.sh`
```

The skill's `references/plugin-features-reference.md` file holds the detailed patterns.